During a settings cleanup, an admin at a recipe app company switches off an audit interface that seemed unused. Days later the dashboard that shows Anthropic staff views of the company's content stops updating, and the team fears that the records for that period are lost.

The admin turned off the Compliance API. The dashboard reads Access Transparency events, the `anthropic_access` activities that record human views of covered content, from that API's Activity Feed. With Access Transparency enabled, Anthropic records these events even while the Compliance API is off. They can be read only while it's on.

Turning the Compliance API off stopped the team's access to the events, but recording continued. The fix is to turn the Compliance API back on, after which the Activity Feed returns the events, including those recorded during the gap.